**Can Claude API costs be reported by the hour or minute?**

Hourly or per-minute cost figures are not available from Anthropic's Admin API. Spending comes back one day at a time, and a single request covers no more than 31 days. These are the limits of the Cost API endpoint `cost_report`, whose only supported setting is `"bucket_width": "1d"`. The finer widths `1h` and `1m` belong to the Messages Usage API (`usage_report/messages`), which reports token usage instead of dollars.